Mei runs data pipelines for a publishing house. One nightly job is moving from the editorial team's area to the marketing team's area, and she knows the ID of the account that the job runs under. How does she see where that account belongs and move it?

The Claude API lets her manage a service account's workspaces starting from the service account itself:

```
GET    /v1/organizations/service_accounts/{service_account_id}/workspaces
POST   /v1/organizations/service_accounts/{service_account_id}/workspaces
DELETE /v1/organizations/service_accounts/{service_account_id}/workspaces/{workspace_id}
```

List Workspaces For Service Account (`GET`) shows its workspaces. Add Workspace To Service Account (`POST`, same path) adds one. Remove Workspace From Service Account (`DELETE`) removes the workspace named by `workspace_id`. Mei lists the workspaces, adds marketing's, and then removes editorial's.

Admin API keys are not accepted on these endpoints. Each needs an OAuth access token with the `org:admin` scope, from `ant auth login --scope org:admin` or a workload identity federation rule.